The default for thinking `display` differs between Claude Sonnet 5.6 and several older models. With `display` unset, Sonnet 5.6 returns `thinking` blocks that have a signature and no text, which hides both the reasoning and the progress updates written between tool calls. Claude Sonnet 4.6, Sonnet 4.5, Sonnet 4 and Haiku 4.5 default to `"summarized"`. Messages API code coming from those four models must request summaries to keep receiving thinking text:

```json
"thinking": { "type": "adaptive", "display": "summarized" }
```